For Claude to change course after a tool call goes wrong, it needs to be told what happened. Applications built on the Claude API run their own user-defined tools, the functions Claude asks to call, and those functions can fail. If a `search_database` call cannot complete, the application should send back a message that explains the problem, which gives Claude a basis for adjusting what it does next. Returning such informative error messages is what handling errors gracefully means in tool use.